Prompt injection is a standing risk for an agent fed Linear issues, since any member with access to the Linear workspace can author the title, description or comments that become its prompt. The Claude Managed Agents bridge for Linear in anthropics/claude-quickstarts reduces that risk, without eliminating it, by marking the issue text off as data: the system prompt instructs the agent to read tagged content that way, and `src/agent.ts` encloses each part in a tag such as `<linear_issue_description>`.